Picture a Claude Enterprise MCP tunnel with two Helm installs in the same cluster and a stopped Docker Compose install on a host. A tunnel check needs the certificate authority (CA) fingerprint from all three. The engineer targets each Helm install by its own name and cluster context, and the stopped install by its own deployment directory. Collecting fingerprints this way is the step called **List the CAs in use**.